**How will the Model Context Protocol's Governance Working Group know that its early document work succeeded? Is publishing something enough?**

Publishing alone does not meet the bar. Two of the MCP Governance Working Group's six-month success criteria (by 2027 Q2) attach a number to the document work. The decision-recording convention, which defines what is decided, who ratifies it and where it is recorded, must be adopted and applied to at least 3 recorded meetings. The community values doc must land in `docs/community/`, and its draft must have received at least 3 substantive community comments beforehand. The 2027 Q2 date assumes charter approval in November 2026, since the horizon runs from the charter approval date.